**What to do before creating an EFS bucket on Google Cloud**

Before a setup file can build a bucket in your Google Cloud project and grant Anthropic access to it, your organization's policies have to permit both actions. For that reason, the work is ordered with policies first and the bucket second: review the Google Cloud organization policies, then create the bucket and test it. This sequence applies to customer-owned storage on Google Cloud Storage, the part of Enterprise Frontier Safeguards (EFS, a beta Claude Platform feature) that places a workspace's Sealed Safety Data in your own account.